A stem cell researcher sees her cells separating by whether they are dividing, which hides the differentiation signal she set out to study. She asks how to account for this in her single-cell RNA-seq analysis.

Cell cycle scoring is the relevant step. The single-cell-rna-qc skill in Anthropic's bio-research plugin comes with scverse QC guidelines that recommend it when cell cycle effects confound the biological signal. The tool they name is scanpy's `score_genes_cell_cycle`. Scoring allows the analyst to regress out cell cycle phase or otherwise account for it. The recommendation is conditional: it applies when the cycle is interfering with the question being asked, as it is in her data. Cell cycle scoring is not part of the skill's QC workflow, so she runs the scanpy function as a separate step.